An agent writes a program, the program is executed, and a feature has to permit both. Claude Managed Agents gives each of these its own name. The agent-written program that runs many agents and merges their results is the workflow. One execution of that program is a workflow run. The feature that allows the agent to write such programs and start runs is dynamic workflows. Workflow runs have beta status.